Letting a Claude Code plugin be switched off through its settings file needs one test in the bash script: if the `enabled` value, stored in `ENABLED`, is anything other than `true`, the script ends with status 0. Written out, the check is `if [[ "$ENABLED" != "true" ]]; then exit 0; fi`. It comes after loading and validation and before the configuration is used, in the complete example of the plugin-settings skill's parsing-techniques reference from Anthropic's plugin-dev toolkit.